**I pasted a sample Security posture query into my SIEM and got a syntax error. Which SQL dialect is it?**

*It looked like SQL, so I assumed it would run as is.*

It is not any dialect. Each of Anthropic's sample Security posture detection rules pairs a plain description with a query written in no particular query language, so you translate it into whatever your security information and event management (SIEM) system uses.

When translating, sort the names into three groups. Most are field names from the Compliance API Activity Feed, such as `type`, `status` and `actor.user_id`. The name `stored_at` stands for the time you stored an activity. Any other name is your own list or alias; `allowed_user_ids`, for example, is a list that you keep in the SIEM.